# Troubleshooting: a Claude for M365 connector reports "Failed to fetch", "Load failed", or "timed out"

**Applies to:** the Claude for M365 add-ins (Claude for Excel, PowerPoint, Word, and Outlook) deployed through Amazon Bedrock, Google Cloud Vertex AI, Microsoft Foundry, or an LLM gateway. A connector here is an MCP (Model Context Protocol) server that the admin has configured for the add-in.

**Symptom:** a connector is marked "Connection failed". That label means the add-in couldn't use the MCP server from the user's machine.

**Find the exact error.** Select the + button at the bottom of the chat pane, then select Connectors. The error text appears under the connector marked "Connection failed".

**What these three errors mean.** "Failed to fetch", "Load failed", and "timed out" all say that the browser gave the add-in no response. Check each of the four causes below.

1. **Blocked host.** Confirm that the MCP server's host is on your network allowlist. The host of its authorization server has to be on the allowlist as well.
2. **Missing CORS headers.** Compare the server's responses with the add-in's CORS (Cross-Origin Resource Sharing) requirements for connectors.
3. **An `http` address.** The add-in's page is loaded over `https`, so the browser blocks requests to an address such as `http://tools.example.com/mcp`. Serve the MCP endpoint over `https`, and list the `https` address for the connector.
4. **A slow server.** The "timed out" error can also mean that the server needed more than 15 seconds to answer.

An error saying the server "refused the credentials it was sent (HTTP 401)" is a different case. There the server did respond, and the fix lies in the connector's credential or sign-in settings.